Once a service account, a federation issuer, and a federation rule exist, a pipeline can run the Anthropic Terraform provider against the Claude API with Workload Identity Federation. Three tasks remain inside the job. Write the workload's identity token to a file; the guide for your identity provider shows where that token comes from. Put a federation profile in the configuration directory under `configs/`, for example `configs/release.json`. Finally, point the provider at it by giving `ANTHROPIC_PROFILE` the profile's name, which here is `release`.